A working folder in Claude Cowork is a folder on the user's computer that Claude reads from and writes to. To set one up for a campaign brief, drag the strategy notes, the brief template, and the brand guidelines into a single folder, such as Campaigns / Spring-Launch, and give Claude access to it in the Claude desktop app. Claude then saves the formatted brief and the deck back into that folder, next to the source files.